Printing every plugin ID on a Slack Bundle from Python takes one call and a loop over `result.plugin_ids`:

```python
client = anthropic.Anthropic()

result = client.beta.organization.claude_tag.bundles.plugins.retrieve("capp_011CZkZjLP1cWxj5EtMmdgbq")
for plugin_id in result.plugin_ids:
    print(plugin_id)
```

The Bundle is a Claude Tag Bundle, the source of Claude's tools in Slack, and the call uses the beta Claude Tag API for Claude Enterprise organizations. Writing goes through the sibling method `update`, which accepts the Bundle ID and a whole `plugin_ids` list that overwrites the previous one. Both methods live under `client.beta.organization.claude_tag.bundles.plugins` in the Anthropic Python SDK.